**Retrying when Claude Code can't confirm a command's location**

Claude Code may be unable to verify that a command's working directory is the one in which its permission was checked. The recovery is a retry, which you request from Claude. The error for this case is `Could not confirm that working directory "<cwd>" is the directory that this command was permission-checked in`. A message containing `no longer leads where it did` is handled the same way, with another attempt by Claude.